**I'm new to the organization side of the Claude API. We archived a service account last week, and now my membership lookup for it returns 404. Is that normal?**

That is the expected result. The Get Service Account Workspace Member endpoint, part of the Claude API's beta organization API, returns a 404 error when the service account is archived. The request in question is:

```
GET /v1/organizations/workspaces/{workspace_id}/service_accounts/{service_account_id}
```

So after you archive a service account, this call no longer gives you its membership record or its `workspace_role`. The neighboring case has a different status code: if the workspace is the thing that is archived, the endpoint returns 400. In either case the call is made with an `org:admin`-scoped OAuth access token, because Admin API keys are not accepted here.